Priya leads a support team and has been editing a system prompt for an hour. Each draft describes a slightly different agent, because she never settled what the agent is for.

In Anthropic's agent-sdk-workshop repository, a new breakout (a workshop agent for one use case) is designed before any config is written. Priya should close `config.py` and answer three questions in the breakout's `README.md`. First, what is the agent's job, in one sentence? "Triages incoming support tickets" is the right size. Second, what data does it need? A useful test is to list what a human doing that job would have open on their screen. Third, what is the interesting judgment call, the case where the obvious move is wrong? With those three answers written in the README, she can go back to the config.